**Claude for Government Web**

Claude for Government Web was the browser-based web app that agencies used before moving to Claude Desktop connected to Claude for Government. The web app is retired, and users can't open it anymore. Its retirement doesn't cut people off from their earlier work: the Claude for Government Web import is still available, and each user can run it to copy their own conversations and projects into Claude Desktop.